€1.45M in annualized savings in the first week came from continuous price monitoring and automated supplier outreach covering 120+ SKUs (stock-keeping units) and 15+ suppliers. The agents doing the work were Duvo's, built on Claude. The customer had thousands of commodity-linked SKUs in five markets that it had reviewed at most once a quarter, often never. Anthropic's case study identifies it as Rohlik Group, which it calls Europe's leading online grocer, with revenue above €1.5 billion.